**Q: I was about to hand-write all the plumbing for our self-hosted sandbox in Claude Managed Agents. A colleague says helpers already exist. What are they called?**

Your colleague is right. In code, Claude Managed Agents self-hosted sandboxes use these names:

- `EnvironmentWorker.run` and `handle_item`
- `environments.work.poller(drain)`
- `beta_agent_toolset`

The `ant` CLI, Anthropic's command-line tool that exposes every API resource as a subcommand, has two matching commands:

```
ant beta:worker poll
ant beta:worker run
```

Note the `beta` prefix on `beta_agent_toolset` and on both CLI commands, and keep it when you type them. All of these belong to the self-hosted sandbox feature, the one declared with `config: {type: self_hosted}`. Read up on them before building your own worker from scratch.